A trial that runs at multiple sites and needs centralized safety oversight calls for adverse event text fitted to that design. So does a trial that gives placebo to a population with a diagnosed disease, takes participants through washout from their current medication regimen, requires selection of an appropriate toxicity grading scale, or involves an investigational new drug or device. These characteristics are named, "including but not limited to", in Section 8.3 of the NIH/FDA clinical protocol template in Anthropic's clinical-trial-protocol skill (anthropics/healthcare).